Before approving a new integration, Dmitri, a developer at a sporting goods retailer, likes to read the complete technical reference instead of relying on a marketplace summary. His merchandising team has asked to use Merchkit with Claude, and he wants the details.

Merchkit's Claude marketplace listing points to its full documentation at https://docs.merchkit.com/developers/mcp. The listing itself gives an overview of the plugin: what it can do with a product catalog, how write previews and scoped permissions work, who it is for, the OAuth requirement, and the names of its tools. For anything beyond that overview, Dmitri goes to https://docs.merchkit.com/developers/mcp, which Merchkit identifies as the full documentation for its plugin for Claude.